The preview pane in Claude Desktop's Code tab gained a browser-style address bar in v1.21459.0, released 2026-07-14. The same version changed what the pane does with a page it can't display. Instead of showing a blank page, it presents a clear message and offers the option to open the site in your browser.